Identifying the one behavior that most often drags down a target metric takes a comparison: the weakest train cases of a Claude-powered app against a couple of the strongest. The material for it is the artifact as it currently stands, the train rows from `results.jsonl` (each carrying its complete `grade` dict) and the transcripts for those rows. In eval hill-climbing, the loop of editing the app and rerunning a fixed eval, this work is handed to the analyzer subagent.